# Common questions about repairing MCP tunnel setup in Claude Enterprise

**Can I rerun setup just to see whether it helps?**
No. Running setup and revoking a certificate authority (CA) are repair actions, and you take them only when a procedure's step or a troubleshooting fix calls for them.

**Who opens the tunnel's page in claude.ai?**
An Owner does, meaning someone with the Owner or Primary Owner role. The page is reached from **Organization settings > Tunnels** at https://claude.ai/admin-settings/tunnels.

**Our tunnel shows a Beta badge. Do the repair steps cover it?**
A **Beta** badge, a **Beta token**, or a missing **Connect tokens** section marks a research preview tunnel. The repair steps cover such a tunnel only on release 3.0.0 or later. On an earlier release, follow the upgrade from research preview or contact your Anthropic account team.

**We didn't call our install `mcp-tunnel`. What changes?**
Substitute your install name for `mcp-tunnel` in every step and command, including those in linked procedures. Unless a step says otherwise, Helm commands also use `values.yaml`, and Docker Compose commands run in the install's deployment directory.

**There are no steps for Kustomize. Which ones apply?**
Installs that use Argo CD or `kubectl apply`, Kustomize included, follow the Helm steps wherever their tool has none of its own.

**Why does setup never run on our `kubectl apply` install?**
`kubectl apply` requires the certificate option in which you supply your own server certificate, and setup doesn't run under that option.

**Setup needs a token and ours isn't valid. Should we retry?**
A plain rerun is the wrong procedure. When setup needs a token, such as to add its CA to the tunnel, and has no valid one, run setup with a new token instead.